**Plans for Ember AI beyond accounting**

Ember AI, the Claude-powered chat interface from accounting software provider Campfire, figured in a roadmap that extended beyond accounting. As described in Anthropic's case study, Campfire planned to make Ember AI available to heads of departments of non-finance teams, such as sales, engineering and marketing. Access was to come through integrations with platforms like Slack, which the case study says is possible because of Ember AI's conversational interface.